A sports statistics site has two Claude-powered features with opposite needs. A comparison widget looks up four teams, and those lookups don't depend on each other, so the developer would like them requested together. A fantasy-league editor drops one player and then adds another, and she wants those steps to come one at a time.

Parallel tool use on Claude Platform addresses both. Parallel tool calls are multiple tool calls that Claude makes together, and they can be enabled or disabled. The developer enables them for the comparison widget and disables them for the roster editor.

Working with parallel tool calls also involves formatting them and attending to the message history, meaning the conversation that the application sends back to Claude. She should check both when she builds the comparison widget.